**I inherited a Claude API latency report and want to know where to pick up. Will it tell me what the last person never tested?**

It should. A measured latency search reports its gaps no matter what ended it: a finished plan, a met target, budget or time down to the held-back amount, or the user's stop. Look for three lists: levers not tried, configurations (model, effort and thinking settings) not run, and combinations of changes not crossed. Each item carries its expected size and what testing it would cost. If the finding says "no changes recommended", the baseline turned out to be both results, at today's cost and within the cost limit.